**Q: To route non-EFS traffic on Bedrock, I figured I'd create a second project and leave EFS off, mirroring a non-EFS workspace on Claude Platform. Sound right?**

You don't need the second project. On Amazon Bedrock, the counterpart of a Claude Platform workspace without Enterprise Frontier Safeguards (EFS) is sending requests without a project. Include the end customer's user profile ID and leave the project ID out.

Two cautions follow. A request that names no project can be served without EFS and with no error, so an EFS customer's request that loses its project ID may not fail visibly. And when you turn EFS off for an end customer, move their requests off the project first: after you set `--opt-in disabled` on the enrollment, requests that still name the project can fail with a 400 error.